**Q: I changed `GOOGLE_CLOUD_PROJECT` to my new project, but Claude Code's Vertex traffic is still going to the old one. What am I missing?**

Check `ANTHROPIC_VERTEX_PROJECT_ID`, because that variable is what Claude Code uses to address requests to Google Cloud's Agent Platform (formerly Vertex AI). It wins even when a different project appears in `GCLOUD_PROJECT`, in `GOOGLE_CLOUD_PROJECT`, or inside the credential file that `GOOGLE_APPLICATION_CREDENTIALS` points to. To move Claude Code to the new project, update it directly, replacing the placeholder with your GCP project ID:

```bash
export ANTHROPIC_VERTEX_PROJECT_ID=YOUR-PROJECT-ID
```